**Stopping a conversation from being condensed during a break**

Tomás is a graduate student who leaves Claude Code open while he teaches a two-hour lab. When he returns, a notice says the conversation was compacted while it sat idle, and he would rather have kept it as it was.

The setting he needs is idle compaction. Compaction replaces earlier conversation with a summary, and Claude Code 2.1.302 (October 16, 2026) added a switch for the idle kind. To use it, Tomás types:

```
/config
```

He then finds the `Idle compaction` row and turns it off. The same row turns it back on if he changes his mind. That release also changed the notices shown after an idle compaction so that they say how to turn it off, which means on 2.1.302 the notice itself points him to the fix.